Claude Opus 5 replaces Claude Opus 4.8 as a drop-in upgrade with the same feature set on Claude Platform. Its intended uses are complex agentic coding and enterprise work, and it is strongest on deep reasoning, agentic and long-horizon work, and test-time compute scaling. The Fable models are still the highest-capability tier. Two operational details differ from Opus 4.8: the prompt-cache minimum falls from 1024 to 512 tokens, and Opus 5 draws on its own rate-limit bucket rather than the combined Opus 4.x pool.